**Who writes the tool-calling cycle**

A developer who wants an agent to call tools repeatedly until it has enough information does not have to code that repetition. Writing the tools and configuring them is the whole job. From there the model, `claude-sonnet-4-6` in Anthropic's Python agent-sdk-workshop guided demo, finds the tools in its context and picks calls and arguments. The SDK runs each call and feeds back the result, round after round, before the final answer is written. This orchestration is the agentic loop of the Claude Agent SDK.